Aisha's Model Context Protocol (MCP) server fetches documents from a third-party file service. When someone asks for a file before linking their account, the server answers with a generic failure, and the client cannot tell that a browser sign-in would fix it.

MCP has a dedicated error for this. URL mode elicitation directs a user to an external page, and SEP-1036 (created 2025-07-22) says that a server MAY return a `URLElicitationRequiredError`, JSON-RPC error code `-32042`, when a request cannot be processed until such an elicitation is completed.

The error has a strict limit: the server MUST NOT return it except when URL mode elicitation is required by the user interaction. Aisha returns `-32042` for the unlinked account, but she cannot use it for a missing file or another unrelated failure. SEP-1036 records the design as accepted at Final status, and later changes appear in the current MCP specification.